In the seo-ai-visibility audit checklist, part of Anthropic's Small Business plugin, things that are missing count as results. The checklist says the `/llms.txt` file is usually absent from a site and treats that absence as a finding. It also instructs Claude to name anything that cannot be reached during the crawl. When a page linked from the site's main menu returns a 404 (page not found), that error is recorded as a finding in itself.